**Does a late tool result count as the user saying yes?**

*Our approval logic unlocks risky actions when a `user` message follows Claude's turn. Claude asked whether to deploy, ended its turn, and then our test job's result went out. Should that unlock the deploy?*

It shouldn't. With async tools on the Claude Messages API, a call first answered with `status: "running"` gets its outcome later, in a `tool_result` block that travels in a `user` message. When you send that message after Claude has ended its turn, it has the `user` role, but it delivers tool output and holds no decision from a person. Don't count it as approval of a risky tool call. If Claude responds by calling the deploy tool, that call is still unapproved.